**Seven labels for TRES plugin feedback**

Seven categories cover the feedback a user can give about the TRES Finance plugin for Claude Code. Six are specific: Bug report, Feature request, Improvement, New skill idea, MCP / data issue and Positive feedback. Comments that fit none of those, for example about onboarding, documentation, confusion or workflow friction, fall under General feedback. The classification is defined in the `tres-request-skill-update` skill.